**Decision guide: what goes into the sprint, according to /sprint-planning**

This guide covers the /sprint-planning skill from the product-management plugin in Anthropic's knowledge-work-plugins repository.

**Is this the right skill?** Its description points to four cases. Use it if a new sprint is kicking off, if a backlog needs sizing against team availability with paid time off (PTO) and meetings accounted for, if someone must decide what is P0 versus stretch, or if there is carryover from the last sprint to handle.

**Is the information at hand?** The skill asks about five things: the team and each person's availability this sprint, the sprint length in days or weeks, the prioritized backlog, unfinished carryover from the last sprint, and dependencies blocked on other teams. A tracker is not required for the backlog, because pasting or describing it is accepted alongside pulling it from a tracker.

**Which priority does an item get?** The sprint backlog template offers three:

- If the item must ship, it is P0.
- If the item should ship, it is P1.
- If the item is a stretch, it is P2.

Whatever its priority, each item is listed with a point estimate, an owner and its dependencies.

**What if work runs long?** The skill's tips advise identifying stretch items so that the team knows what to cut when things take longer than expected.

**Should unfinished work be committed to again?** The tip here is "Carry over honestly". When something didn't ship, the team should understand why before re-committing to it.